# Change review: reorganizing a Jira connector in Claude Tag

**Proposal from the admin.** Claude Tag's Jira connector was added from the **Claude's connectors** tab. The plan has three changes, made on the connector's page by someone with the **Owner** role or the **Claude Tag Admin** permission.

> 1. Limit the first credential to #support by adding that channel with **Add place**.

*Needs another step.* The first credential sits on the **Slack** row under **Assign access**, so it reaches every workspace and channel. Open that row's **Access** picker and clear the credential's checkbox. Then click **Add place**, choose #support under **Where**, check the **Credential** the dialog fills in, click **Add**, and finish with **Save changes**. Choose the channel itself, since adding its workspace would cover every channel in that workspace.

> 2. Add a second Jira credential for #engineering, which will work once saved.

*Partly right.* The control is **Add credential**, in the **⋮** menu at the top of the connector's page. A second credential doesn't apply anywhere at first, though. It stays off everywhere until #engineering is chosen for it under **Assign access**. With two credentials on the connector, the **Credential** field in the **Add place** dialog can be changed, so confirm that it shows the new one.

> 3. Extend a credential that #billing already uses to #finance.

*May be refused.* If **Assign access** answers "This credential was added for one place only", the credential stays in #billing. To use Jira in #finance, connect the service again at that place: open the channel's page from the **Channels** tab, click **Add** under **Claude's access**, select **Connector**, and pick Jira under **Connect new**.